Carmen writes a Claude Code plugin for a game studio. It adds a level-checking tool and hides one that her artists never need. When Claude hands part of a job to helper agents, she wants those helpers to see the same adjusted set of tools, and she is considering writing a reminder into each agent's instructions.

A `tool.list` plugin hook covers this. It is the hook through which a plugin adds tools or removes them. Claude Code 2.1.323 (November 12, 2026) changed `tool.list` plugin hooks so that the tools they add or remove apply to the model and to every agent.

On that version, Carmen makes her additions and removals in the `tool.list` hook once. The reach works in both directions: the tool she removes is removed for every agent as well, so she checks that none of them depends on it.